**Q: Our telemetry collector needs auth. Which Claude Desktop managed config keys handle that, and since when?**

Claude Desktop v1.30096.1 (2026-08-13) added two OpenTelemetry keys for this. `otlpAuthMode` is an enum for collector authentication and takes `none` or `inference-credential`. `otlpHeadersHelper` is a string that sets the OpenTelemetry headers helper script.

Those two names are the MDM keys, which you use for plist or registry deployment. If you configure the app through a local file or bootstrap remote configuration, the same settings are nested under `otlp` with shorter names:

```json
{
  "otlp": {
    "authMode": "<none|inference-credential>",
    "headersHelper": "<string>"
  }
}
```